**Knowing the Data Before the Analysis: Daloopa and Kensho in Claude**

Claude performs financial analysis by drawing on integrations, which are connections to outside data providers. These providers do not cover the same ground. Daloopa concentrates on SEC filings and company fundamentals. Kensho supplies comprehensive S&P Global market data along with information on business relationships. An analyst who knows this split can name the right provider in each prompt.

For that reason, a session should open with a check of what Claude can actually reach. Two suitable opening questions are:

- "What S&P Global financial data can you access through Kensho?"
- "Can you retrieve segment data through Daloopa?"

The answers serve two purposes. They stop the analyst from requesting work that depends on data Claude cannot get, and they show which integration to specify for each type of analysis.

The same check applies at the level of a single company. A request for data that does not exist, or that the current integrations do not carry, can derail an analysis. Asking first avoids building on a gap. Before studying Spotify, for instance, the analyst asks, "What operational metrics does Daloopa have for Spotify?"

Availability is only half of the preparation, because the opposite problem is abundance. Claude's financial integrations can pull datasets spanning hundreds of metrics over many years. Asking for all of it wastes time, adds processing complexity and makes the important figures harder to focus on. The analyst therefore settles on the analytical objective first and then requests only the data that directly supports that objective.